# How to ground Claude's analysis of a long document in quotes

When a task sent to Claude involves a document of more than 20k tokens, ask for verbatim quotes before asking for any analysis. Extracting the exact wording first ties Claude's response to the real text and reduces hallucinations, meaning statements that are false or that conflict with the supplied context.

**Step 1: Mark off the document.** Wrap it in XML tags whose name describes it, such as `<policy>`.

**Step 2: Request extraction, with a way out.** Ask for the exact quotes most relevant to your question, and give Claude a fixed phrase to use if nothing qualifies.

**Step 3: Request analysis tied to the quotes.** Have Claude refer to the quotes by number and rest its analysis on them alone.

A prompt for reviewing a long travel expense policy looks like this, where `{{POLICY}}` stands for the document text:

```text
Review this travel expense policy for its rules on international trips.
<policy>
{{POLICY}}
</policy>

1. Extract exact quotes from the policy that are most relevant to international trips. If you can't find relevant quotes, state "No relevant quotes found."

2. Use the quotes to analyze the rules, referencing the quotes by number. Only base your analysis on the extracted quotes.
```

**Step 4: Consider closing off outside knowledge.** A related advanced technique, external knowledge restriction, adds an explicit instruction that Claude should draw only on the provided documents and leave its general knowledge aside.

**Step 5: Check what matters.** Quote grounding and knowledge restriction lower the rate of hallucination significantly, but some risk remains. Validate critical information yourself, above all when a high-stakes decision depends on it.